**Briefing: the Thuztra plugin for Claude Code**

Thuztra is the name of both a desktop app and a plugin listed in the Claude marketplace on claude.com. The plugin's job, as its listing describes it, is to teach Claude Code to use the desktop app.

The listing names four activities that the plugin covers:

1. **Checking data.** Claude Code learns to check data with the Thuztra app.
2. **Scanning for look-ahead.** In backtesting, look-ahead generally means that a test draws on information that would not yet have been available at the moment being simulated.
3. **Backtesting Python strategies.** A backtest runs a strategy against historical data to see how it would have performed. The strategies here are written in Python, and the listing says that they are backtested through Thuztra.
4. **Reading the curve-fit verdict.** Curve-fitting generally refers to a strategy that has been shaped too closely to the past data it was tested on. The verdict on this point is Thuztra's own, and the listing says that the plugin teaches Claude Code to read it "honestly."

One condition limits all four activities. The listing describes the plugin as "Skill only", meaning that it teaches Claude Code the workflow and does not replace the app. To carry out the workflow, a user also needs the Thuztra desktop app, which is available for Mac, Windows or Linux.